**Double `Esc` in Claude Code**

Pressing `Esc` twice opens the Claude Code rewind menu, the same menu that `/rewind` opens, provided the prompt input is empty. In vim mode, the two presses must come from NORMAL mode. Outside vim mode, the shortcut behaves differently when the prompt input holds text: it clears that text and the menu stays closed. The cleared text goes into your input history, and pressing `Up` brings it back once you finish in the rewind menu.